**Some old Office documents reach my Inference hooks server as `found` and others as `unreadable`. I thought legacy formats always failed?**

Age alone doesn't decide it. An old file whose Microsoft Purview label can be read gives `found`. You get `unreadable` with `reason` `legacy_binary` only when the file is in an older binary Office format and no label could be read.

In a file frame (Claude Enterprise, with file checks in beta), `sensitivity_labels.type` `unreadable` means the file can hold a label but something in the file prevented Anthropic from reading one. The other reasons are:

- `encrypted`: encrypted or rights-protected, though not every such file reports this reason.
- `damaged`: the file is damaged.
- `too_large`: the label data, or the structure holding it, exceeds what the read allows. Your organization's file size limit is unrelated.
- `null`: no other reason fits.